Schedulers need to know how much of their own judgment a suggested move still demands, and a bare proposal leaves them to over-trust it or ignore it. An explicit list of checks solves this and spares them from redoing the analysis. For example, a proposal may report due dates and cell B's routing as checked, while the fixture, a certified second-shift operator and material availability remain unchecked. Such a move counts as only partially checked. Anthropic's Claude for Manufacturing plugin instructs Claude to disclose these gaps in the reschedule proposals of its daily-production-report skill.